**Q: Do I really have to copy the session ID every time I run `claude attach` or `claude logs`?**

No. Claude Code v2.1.290 let both `claude attach` and `claude logs` take part of a session's name in place of the ID. If you have a background session named `flaky-test-investigation`, a fragment of the name can stand in:

```bash
claude attach flaky
claude logs flaky
```

A background session is a full Claude Code conversation that keeps running without a terminal attached, and attaching enters that conversation. Session names appear on the rows in agent view, which you open with `claude agents`. Agent view is in research preview, and partial names were added in v2.1.290, so use the session ID on earlier versions.